The Salesforce in Claude beta has a prerequisite on the Salesforce side: the organization needs access to the latest Sales Cloud enterprise edition to be eligible. Salesforce in Claude is the plugin from Salesforce that brings Salesforce data and workflows into Claude. Having the right edition establishes eligibility, and the organization additionally needs a paid Claude plan and Salesforce's approval through the beta sign-up.